**Q: I've hired for years and always noticed gaps, sloppy formatting and awkward English. How does the small-business plugin's screener treat those?**

The hiring-screener skill in Anthropic's small-business plugin keeps all three out of the score, with conditions on two of them. Employment gaps are excluded because they can come from caregiving, illness, immigration or layoffs, and the skill calls them "Not evidence of anything." Resume formatting, and typos beyond what is relevant to the job, are treated as a proxy for schooling; they count only if the job requires written output. An accent, or ESL (English as a second language) markers in a cover letter, are described as protected and as unrelated to the work unless the role is language-specific.